The Claude Partner Network reseller program was presented by Anthropic as a way to help businesses work with partners in their local languages and currencies, and through existing contracts with the authorized partners they already work with. Anthropic's stated reasoning was that businesses have long relied on trusted local partners to adopt new technologies, and that those moving AI into production need partners with deep technical expertise and strong support behind them.